Takahiko Inaba, Head of AI at Nomura Research Institute (NRI), said in Anthropic's case study that "Generative AI can automate routine tasks, enhance productivity of existing workers, and provide 24/7 customer service capabilities—directly supplementing Japan's workforce needs amid the country's growing workforce shortage." The case study also notes that NRI has been researching and developing natural language processing technologies in Japan for over 20 years.